"We never picked one, so I assume we get none," a developer wrote in the handover notes for a ski-resort chatbot, under the question of which Claude API revision it uses. The bot's call is short:

```csharp
AnthropicClient client = new();

MessageCreateParams parameters = new()
{
    MaxTokens = 1024,
    Messages = [new UserMessageParam { Content = "Which lifts suit beginners?" }],
    Model = Model.ClaudeOpus5_6,
};

var message = await client.Messages.Create(parameters);
```

The note is wrong. Every request to the Claude API uses an API version, including this one. With the Anthropic C# SDK, the installed major version of the `Anthropic` package determines it: requests use the API version that was current when that major version was released. The corrected note should record the package's major version. Version 13.0.0, for instance, is the first to use `2026-10-21`.